The Rate Limits API on Claude Platform can write limits at the workspace level only. Its Set Workspace Rate Limits endpoint sets or clears a workspace's overrides for one rate limit group per request, and the change takes effect within about an hour. Until then, the earlier values still govern the workspace's requests. Organization-level limits can't be changed through this API; an organization that needs higher limits has to request them. Setting workspace limits isn't available on Claude Platform on AWS.